**Brokered sign-in, step by step**

Brokered sign-in in Claude Desktop on 3P, available on Windows and macOS, moves the Microsoft Entra ID login into the operating system's own Microsoft sign-in component, the OS identity broker. The operating system displays its account picker. The user then selects a work account or signs in to one, and the broker issues the token. No web browser opens at any point, and Claude Desktop never handles the user's password.